**Q: The `clear-addin-cache` script only previews until I add `--apply`. Does the sideload script in claude-for-msft-365-install work the same way?**

No, the sideload scripts install directly and have no dry-run. Sideloading a manifest for the Claude Office add-in is additive and idempotent, whereas `clear-addin-cache` is destructive and therefore stays dry-run by default.

Because the install names its entry by the add-in `<Id>`, removal is the exact inverse. On macOS:

```bash
./scripts/clear-addin-cache.sh --id <GUID> --apply
```

On Windows:

```powershell
.\scripts\clear-addin-cache.ps1 -Id <GUID> -Apply
```

You don't need to assemble this yourself, since the sideload script prints the precise remove command when it finishes.